**Q: What goes in the settings object when I join a session with the Zoom Video SDK UI Toolkit?**

A: In the examples from the Zoom plugin's `ui-toolkit/web` skill, the config object passed as the second argument to `joinSession` has five fields: `videoSDKJWT`, `sessionName`, `userName`, `sessionPasscode` and `features`.

```javascript
const config = {
  videoSDKJWT: "your_jwt_token",
  sessionName: "my-session",
  userName: "John Doe",
  sessionPasscode: "",
  features: ["video", "audio", "share", "chat", "users", "settings"],
};

uitoolkit.joinSession(container, config);
```

Both the vanilla JS example and the Next.js/React example leave `sessionPasscode` as an empty string, and both set `features` to the same six values: video, audio, share, chat, users and settings.